A developer building a renovation cost estimator wants to log Claude's working separately from the final figure. Her workaround asks for both in one reply and splits the string on a marker. Adaptive thinking in the Claude API already returns them as different content blocks. In the TypeScript SDK with Claude Opus 5.6:

```typescript
const response = await client.messages.create({
  model: "claude-opus-5-6",
  max_tokens: 16000,
  thinking: { type: "adaptive", display: "summarized" },
  output_config: { effort: "high" },
  messages: [{ role: "user", content: "What is 27 * 453?" }],
});

for (const block of response.content) {
  if (block.type === "thinking") {
    console.log("Thinking:", block.thinking);
  } else if (block.type === "text") {
    console.log("Response:", block.text);
  }
}
```

`display: "summarized"` opts in to thinking text, which is empty by default on Claude Opus 5.6, and `effort` sets the depth. Checking `block.type` first tells the code which field to read: `block.thinking` for reasoning and `block.text` for the answer.